**Same list, same fields: which project is which?**

Looking at which fields are present won't reveal a claude.ai project's kind, because the Claude Enterprise Compliance API describes every project with an identical set of fields and lists them all together. A classic project (a bundle of chats) and a project in the new projects experience (one conversation where Claude coordinates work) therefore have the same shape. One value separates them: `is_coordinated`, which is `false` for classic and `true` for the new projects experience.